**Is CMEK with AWS KMS self-serve? I figured any Claude org could create a key today and plug it in.**

Not until your organization meets three conditions. Before you set up a customer-managed encryption key (CMEK) with AWS KMS for Claude Platform or Claude Enterprise:

* CMEK must be turned on for your organization.
* The Compliance API must be on.
* Anthropic must have approved your organization for Access Transparency.

Look at the Claude Console sidebar before you begin, too. If it shows **Account managed by AWS**, the standard AWS KMS procedure isn't the one for you, and you follow the separate CMEK setup for Claude Platform on AWS. Organizations without that label can go on to write the key policy and create the key once all three conditions are met.